**Q: Why is `size_bytes` missing a value on some chat attachments?**

Older uploads may have no recorded size. In the response of the Get chat messages endpoint of Anthropic's Compliance API (`GET /v1/compliance/apps/chats/{claude_chat_id}/messages`), each message's `files` list describes the binary attachments that the user uploaded. The `size_bytes` field of an upload is a number or null. When it is known, it gives the size in bytes of the file's preferred downloadable variant, for example `12345` for a PDF named `dashboard_mockup_v1.pdf`. It is null for older files that were uploaded before size was recorded.

Code that adds up attachment sizes should handle null as an unknown size, which is different from zero bytes.